Messy Google Sheets exports are the target of one skill in Automations.app's Claude marketplace plugin. Types, dates, blanks and duplicate rows are handled with rules that the listing calls reproducible. Within the plugin, which is called Google Sheets Skills - Automations.app and is described as holding 12 skills, this cleanup skill is `google-sheets-data-cleaning`.